A property manager's maintenance agent should know, when a tenant reports a leak, that the same pipe was patched in an earlier session. The developer's workaround is to paste old notes into each first message. His team runs its own machines for executing the agent's tools.

Agent memory in Claude Managed Agents is the feature for keeping memory across sessions, and the hosted guide Using agent memory has the examples. On a self-hosted server, one extra requirement applies to teams that run their own workers, the processes that run an agent's tools: those workers need a writable `/mnt/memory` directory.

Since his team runs its own workers, he provides `/mnt/memory` and makes sure that it can be written to, following the setup for memory stores in self-hosted sandboxes. The hosted SDK and CLI examples then reach his server from a terminal where `ANTHROPIC_BASE_URL` and `ANTHROPIC_API_KEY` are set.